Changes made before recording began for your organization are not among the Security posture activities that the Compliance API Activity Feed returns. A new integration may therefore get back no activities at all while working correctly. Confirm that the organization has these activities, have a person attest to a security control (record a statement about it), and repeat the request after a while. Until an attestation is created or changed, the expected and valid result is an empty `data` array.